**Q: I keep hearing about "prompt injection." What is it, and is Claude Code immune?**

Prompt injection is a technique in which an attacker inserts malicious text to try to override or manipulate an AI assistant's instructions. Claude Code includes several safeguards against it. In Manual mode, the permission system requires your explicit approval for sensitive operations, and network commands such as `curl` and `wget` prompt by default. For most WebFetch fetches, Claude receives a separate model call's answer rather than the raw page. Claude Code is not immune, however. These protections significantly reduce risk, but no system is completely immune to all attacks, so keep up good security practices, such as reviewing suggested commands before approving them.